**The limit of the Daily brief allowlist**

An allowlist in `environment.yaml` has no effect on tools that run outside the sandbox. In the Daily brief quickstart, a scheduled Claude Managed Agents deployment in the anthropics/claude-quickstarts repository, two tools fall into that category. For this reason the agent definition, `agent.md`, should continue to have both of them turned off: `web_search` and `web_fetch`.